**Three stages of a Claude Messages call in Rust**

Calling Claude Opus 5.6 from the Rust SDK takes three stages: get a client, describe the request, and await the reply. This example also attaches a JSON schema for structured outputs.

```rust
use anthropic::{
    Client,
    types::messages::{JsonOutputFormat, MessageCreateParams, MessageParam, Model, OutputConfig},
};
use serde_json::json;

#[tokio::main]
async fn main() -> anthropic::Result<()> {
    let client = Client::from_env()?;
    let format = JsonOutputFormat::new(json!({
        "type": "object",
        "properties": { "topic": { "type": "string" } },
        "required": ["topic"],
        "additionalProperties": false,
    }));
    let params = MessageCreateParams::builder()
        .model(Model::ClaudeOpus5_6)
        .max_tokens(1024)
        .messages([MessageParam::user("Our talk covers tide pools.")])
        .output_config(OutputConfig::new().format(format))
        .build();
    let response = client.messages().create(params).await?;
    Ok(())
}
```

The stages map to `Client::from_env()?`, `MessageCreateParams::builder()` and `client.messages().create(params).await?`. The five request types in the import come from `anthropic::types::messages`.